**Q: `env` in the Enterprise Admin Console's Claude Code JSON: which variables work?**

Claude Code applies certain kinds of `env` variables from the JSON on the **Claude Code** page, each with its own accepted values.

- Variables that turn off a feature or telemetry to Anthropic, such as `DISABLE_TELEMETRY` and `CLAUDE_CODE_DISABLE_BACKGROUND_TASKS`, apply when set to `1` or `true`.
- Timeouts and size limits, such as `BASH_MAX_TIMEOUT_MS`, apply as whole numbers.
- `OTEL_RESOURCE_INCLUDE_HOST`, which adds the computer's name to OpenTelemetry data, takes `1` or `true`, or `0` or `false`.
- `CLAUDE_CODE_ENABLE_TELEMETRY` and the `OTEL_LOG_` variables apply only as `0` or `false`.

Claude Code ignores any setting that isn't on its fixed list.